The pulse day record is a handoff contract in the claude-for-manufacturing plugin, which lives in the GitHub repository anthropics/claude-plugins-official. A handoff contract defines the shape of data that one skill emits and another part of the plugin consumes. This one is at contract version 1, is defined in `shared/contracts/pulse-day-record.md`, and belongs to chain 3, the morning plant pulse. Step 3 of the `morning-plant-pulse` skill emits it. The Operations Command Center dashboard consumes it in its trend panel and its week-over-week movers, and the next pulse run reads it back.